Forty alerts went in and twelve came out as valid. Wen, the only developer on a library's catalogue website, is ready to close the other twenty-eight tickets unread. Many of those alerts were terse one-liners from her scanner, with hardly any description.

She ran Vulnerability Triage, the feature of the Claude Security plugin for Claude Code that checks whether a list of findings holds up against your code. The findings it rejects aren't discarded. They appear under the heading **Not validated** in the report, `FINDINGS-TRIAGE.md`, which is in a new `CLAUDE-SECURITY-<timestamp>/` directory.

Wen should check those entries herself before closing anything. The triage is more likely to reject a real finding when the list describes it in only a few words, and that describes much of her input. The briefly worded alerts under **Not validated** are therefore the ones most worth comparing with the code by hand.